**Q: So Claude Tag rewrites its own legal review rules every week at Anthropic without anyone checking?**

No, in the weekly routine a person approves the changes. Molly Villagra, a product counsel at Anthropic, created a routine that instructs Claude Tag to review the week's counsel feedback each Friday and propose an update to the shared instructions of the marketing legal review Slack channel. The proposal goes to her for approval. Claude Tag is the product that brings Claude into chat tools like Slack. According to Anthropic's August 28, 2026 post, the routine was inspired by an earlier feedback loop, in which Villagra asked Claude Tag to try verifying items in real time when flagging them and it added that instruction for future reviews.